Logging every attempt, from the first request through each retry, helps when debugging how a refused Claude request moved through a fallback list. With client-side fallback on Claude Platform (a beta SDK feature that performs those retries), registration order is what matters. All requests are visible to an SDK middleware registered after the fallback middleware, so the logging code belongs in one added at that point.